**Q: My browser is Chromium-based but isn't Google Chrome. Since it's the same engine underneath, Claude's extension should work there, right? And what about my phone?**

Neither setup is supported. Claude in Chrome, the extension that lets Claude read, click, and navigate websites alongside you, requires Google Chrome itself. Sharing the Chromium engine does not qualify a browser, since other Chromium-based web browsers are not supported. Mobile devices are also unsupported.

To use the extension, open a Google Chrome window on a computer, find Claude in Chrome in the Chrome Web Store, and click "Add to Chrome." You then sign in with a Claude account on a paid plan (Pro, Max, Ultra, Team, or Enterprise).